**Q: First four lessons of Anthropic's prompt evals course: what are they?**

In Anthropic's prompt evaluations course, found in the anthropics/courses repository on GitHub, the opening four lessons are:

1. "Evaluations 101"
2. "Writing human-graded evals with Anthropic's Workbench"
3. "Writing simple code-graded evals"
4. "Writing a classification eval"

"Evals" is short for evaluations, which measure the quality of your prompts. After the "Evaluations 101" starting point, the sequence moves to evals graded by humans in Anthropic's Workbench, then to simple evals graded by code, and then to a classification eval. These four make up the first part of a nine-lesson course, and the five lessons that follow them are about promptfoo.